**Q: Tab toggles thinking in Claude Code, doesn't it? It stopped working after I updated to 2.0.72.**

Tab was the thinking toggle before that release, but Claude Code 2.0.72 changed the shortcut to Alt+T. The stated reason was to avoid accidental triggers. On 2.0.72, press Alt+T to turn thinking on or off.

That update also brought a speed improvement you may notice while typing prompts. The file suggestions that appear for @ mentions became about 3× faster in git repositories. Version 2.0.72 separately improved file suggestion performance in repositories that contain `.ignore` or `.rgignore` files.